The **Claude Code in terminals and IDEs** column of the **Team** table shows records of Claude Code downloading the organization's settings from outside Claude Desktop. It is on the **Desktop usage** page of a Claude Desktop third-party (Desktop 3P) deployment, visible to members who can open that page, and the records are also in the table's CSV file. The page's session and token counts don't include Claude Code outside Claude Desktop.